**Q: What kind of work counts as in scope for MCP's Progressive Disclosure WG?**

Three activities fall inside the scope of the Model Context Protocol's Progressive Disclosure Working Group, which studies how to organize primitives such as Tools, Resources, Prompts and Tasks:

- **Requirements gathering:** recording use cases and the constraints that come with them.
- **Pattern exploration:** trying different approaches and evaluating how they perform.
- **Proofs of concept:** keeping a shared repository that holds reference implementations and experimental findings.

A write-up of how your gateway handles a long tool list, a comparison of two approaches, or a working prototype would each match one of these categories. Approving spec changes and mandating client or server behavior are out of scope.